A name conflict on a plugin upload may be self-inflicted: a previous try by the same caller could have made the plugin, so look into that first when the Claude Plugins API answers `409` with `plugin_name_taken`. A not-found reply usually stored nothing, and the IDs in the request are the place to start. When neither the IDs nor any other known cause explains it, handle it like a server error, where storage is uncertain. "Almost never stored" is the reading for both `409` and `404`.